**Design note: a trace logger for Claude code execution turns in Go**

A service that calls the Claude API with the non-beta `CodeExecutionTool20260521Param` tool on `client.Messages.New` wants one log line per server-side step. The Anthropic Go SDK returns those steps as content blocks, so the logger walks `response.Content` and switches on `block.AsAny().(type)`. Three concrete types matter.

*What Claude ran.* An `anthropic.ServerToolUseBlock` records the call. The logger prints `b.Name`, the server tool's name, and `b.JSON.Input.Raw()`, the input as a raw JSON string.

*The usual result.* An `anthropic.BashCodeExecutionToolResultBlock` wraps a union in `b.Content`, so the logger inspects `b.Content.Type` before touching any other field. Only `"bash_code_execution_result"` is a normal run. It carries `Stdout`, `ReturnCode` and, in `b.Content.Content`, the generated files. Every other value is an error, described by `b.Content.ErrorCode`.

*The alternate result.* When another tool in the request lists code execution in its `AllowedCallers`, as `web_search_20260209` and later do by default, output can arrive as an `anthropic.CodeExecutionToolResultBlock`. Its type has three outcomes, and the encrypted one has no readable stdout.

```go
for _, block := range response.Content {
    switch b := block.AsAny().(type) {
    case anthropic.ServerToolUseBlock:
        log.Println("call", b.Name, b.JSON.Input.Raw())
    case anthropic.BashCodeExecutionToolResultBlock:
        if b.Content.Type != "bash_code_execution_result" {
            log.Println("failed", b.Content.ErrorCode)
            continue
        }
        log.Println("done", b.Content.ReturnCode, b.Content.Stdout)
    case anthropic.CodeExecutionToolResultBlock:
        switch b.Content.Type {
        case "code_execution_result":
            log.Println("done", b.Content.ReturnCode, b.Content.Stdout)
        case "encrypted_code_execution_result":
            log.Println("encrypted", b.Content.ReturnCode, b.Content.Stderr)
        default:
            log.Println("failed", b.Content.ErrorCode)
        }
    }
}
```

For an encrypted result, the log line reports the exit code and stderr, both of which remain available.